# How to Set Up a Daily Debugging GitHub Action with Claude

This guide describes a GitHub Action that monitors a production application whose logs are in AWS CloudWatch. The Action runs on its own once a day and delegates the whole debugging process to Claude, ending with a pull request for you to review.

## Before you start

Two kinds of access must be in place:

- **AWS permissions for CloudWatch.** The workflow reads production logs through the AWS CLI, so configure appropriate AWS permissions for CloudWatch access.
- **Repository write permissions.** The workflow creates pull requests, and it needs proper write permissions on the repository to do so.

## Build the five steps

1. **Setup.** Check out the repository, install dependencies, and set up Claude.
2. **Log analysis.** Use the AWS CLI to fetch CloudWatch logs covering the last 24 hours.
3. **Error processing.** Have Claude analyze the logs and reduce them to the unique errors.
4. **Fix implementation.** Let Claude attempt a fix for each error in the relevant code.
5. **Pull request creation.** Commit the fixes and open a pull request automatically.

## Choose the schedule

The Action runs every day, and each run looks back over the previous 24 hours of logs. When picking the time of day, consider running it during off-peak hours.

## After each run

The workflow's output is a pull request that holds the committed fixes. Open it and verify the changes before merging, since the fourth step is an attempt to fix each error and the pull request is your opportunity to confirm the result.